**Q: I'm new to PKI. Our company already has an internal root that signs certificates for lots of services. Can I reuse it for our MCP tunnel in Claude Enterprise?**

A shared root like that doesn't qualify. The certificate authority (CA), meaning the certificate that signs the tunnel's server certificate, has to meet both a type requirement and a use requirement. The type is a private, self-signed root. The use is that it's dedicated to the tunnel.

Your internal root may well be private and self-signed, but because it also signs for other services, it isn't dedicated to the tunnel. Create a separate private, self-signed root for the Claude Enterprise MCP tunnel. For a new CA, use an ECDSA key on the P-384 curve.